Searching for a separate AWS edition of the Claude gem took up a developer's morning at a beekeeping-supplies shop. The shop's Ruby product-description writer is meant to run against Claude Platform on AWS, and no such package turned up.

The class for this platform, `Anthropic::AWSClient`, is part of the Anthropic Ruby SDK's main `anthropic` gem and is available in beta. What the shop must add is the `aws-sdk-core` gem, which this client requires:

```bash
bundle add anthropic
bundle add aws-sdk-core
```

The client also has to be told its workspace. One route is the `workspace_id:` argument of the constructor:

```ruby
anthropic = Anthropic::AWSClient.new(workspace_id: "your-workspace-id")
```

The other route is setting the `ANTHROPIC_AWS_WORKSPACE_ID` environment variable. `Anthropic::AWSClient` is distinct from the SDK's Amazon Bedrock classes, `Anthropic::BedrockMantleClient` and `Anthropic::BedrockClient`.